**Q: My understanding is that `/portfolio-rebalance-review` in Claude for Financial Advisors drafts a plan and leaves the decision to me. Have I got that right?**

Yes. In Anthropic's Claude for Financial Advisors plugin, `/portfolio-rebalance-review` first reviews performance, drift versus the IPS (investment policy statement) or model, and model mapping. It then drafts a tax-aware rebalance plan for the advisor to evaluate, and it supplies alternatives on request. The skill also drafts a memo documenting the advisor's rationale. This fits the plugin's stated division of roles, in which the advisor exercises judgment, makes the recommendation and gives the advice.